**"Usage credits required for 1M context" message**

"Usage credits required for 1M context" is a message shown by Claude Code, and its wording was improved in version 2.1.268 (September 10, 2026). The updated text told the user that usage credits turned on in the middle of a session take effect after restarting Claude Code. The release note described this as an improvement to the message.